**SEP-1036 migration path**

SEP-1036 (created 2025-07-22, Final) added URL mode elicitation, for out-of-band browser interactions, to the Model Context Protocol (MCP) and gave three points to ease migration. Servers SHOULD check client capabilities before sending mode-specific elicitation requests. Clients MAY initially support only form mode, the in-band kind, to maintain compatibility. Existing form elicitation implementations continue to work once the `mode` parameter is added to `elicitation/create` requests:

```json
"mode": "form"
```

The proposal records the accepted design, and the current MCP specification takes precedence.